**Q: I grouped by Project and there's a big row with `claude_project_id: null`. So that's all the usage outside Projects, right?**

Not necessarily. On the Claude API's beta endpoint `GET /v1/organizations/analytics/usage`, grouping by `claude_project_id` (the claude.ai Project ID, for Claude Enterprise organizations only) still gives null in four cases:

- usage outside a Project
- usage from products that do not record a Project
- most usage from before Project IDs were captured
- some usage that had no Project assigned when it ran

Usage outside a Project is only the first of these cases, so a null value doesn't measure it exactly. Ranges that reach back to before Project IDs were captured will show most of that older usage as null.